**Is there a way to list my org's RBAC roles from Terraform with Anthropic's provider?**

Yes. The Anthropic Terraform provider includes a data source named `anthropic_beta_rbac_roles`. It returns RBAC (role-based access control) Roles in an attribute list called `items`. That list is read-only, so the data source is something you read roles from rather than a place to define them.

The provider's source address is `anthropics/anthropic`, and `terraform init` installs it from the Terraform Registry for any configuration that uses `source = "anthropics/anthropic"`. Keep in mind that the provider is in public beta. Anthropic says there may be breaking changes that require updates to your configuration as development continues.